Every test passed this morning for a library's book-recommendation agent, so its developer marks the sandbox review as done. The agent's scripts update a deployment through the Claude API from inside the cloud sandbox, and no error has appeared.

Closing the review would be premature. Claude Managed Agents (beta, header `managed-agents-2026-04-01`) sandboxes with `limited` networking are subject to Claude API restrictions, and some of the resulting errors reach sandboxes in stages. A call that works today might still need to move.

A sounder review looks at what each call does and which Claude organization owns its key, instead of at whether it currently succeeds. Creating or updating deployments from sandbox code is one of the cases in which the restrictions matter. The developer should treat that call as a candidate for moving out of the sandbox. Before December 14, 2026, the API accepts many covered calls.